**Troubleshooting: an API error after copying a Claude model's version with a dot**

*What you see.* A call to the Claude API fails after someone sets the model to `claude-sonnet-4.6` or `claude-opus-4.7`, copied from the names Claude Sonnet 4.6 and Claude Opus 4.7. A variant of the problem appears when a teammate pads a whole-number version and writes `claude-sonnet-5-0`.

*Why it happens.* None of those strings is a listed model ID, and incorrect IDs cause API errors. An alias, the recommended identifier for a model, puts a hyphen where the friendly name has a dot. Versions without a decimal simply end at the major number: `claude-sonnet-5`, `claude-opus-5`, `claude-fable-5` and `claude-mythos-5`.

*Fix.* Replace the string with the published alias. For the Sonnet family, the Active models are:

- Claude Sonnet 5.6: `claude-sonnet-5-6`
- Claude Sonnet 5.5: `claude-sonnet-5-5`
- Claude Sonnet 5: `claude-sonnet-5`
- Claude Sonnet 4.6: `claude-sonnet-4-6`

Among the current models, the Active Opus 4-series entries are:

- Claude Opus 4.8: `claude-opus-4-8`
- Claude Opus 4.7: `claude-opus-4-7`
- Claude Opus 4.6: `claude-opus-4-6`

*Verify.* The Models API, which reports live data about each model, can confirm the corrected string. With `client` as a Python SDK client for the Claude API:

```python
m = client.models.retrieve("claude-opus-4-8")
print(m.id)            # "claude-opus-4-8"
print(m.display_name)  # "Claude Opus 4.8"
```

*Token budgets.* The seven models above share the same limits, a 1M-token context window and a 128K-token maximum output. Settings sized for those limits hold for whichever of the seven aliases you meant.